**Letting Claude read files in a chat without changing them**

A user who wants Claude to look through a folder of files during a chat, with no edits to those files, can hold the conversation inside a project. In Claude Desktop on third-party (3P), Claude in such a Chat conversation lists and reads whatever sits in the folders added to that project in the app, and modifying those files is not possible. When an administrator needs to restrict which of those folders Claude reads, the setting that does it is `allowedWorkspaceFolders`.